**How to Report and Document an Unanticipated Problem Under the clinical-trial-protocol Skill's Section 8.4**

The clinical-trial-protocol skill in the anthropics/healthcare repository writes the following procedure into Section 8.4 of the preliminary protocols it drafts. Those drafts do not constitute FDA or institutional review board (IRB) determination or approval.

1. **Check the event against the definition.** Under the definition the skill credits to OHRP/FDA, an incident, experience or outcome must satisfy every one of three tests. It must be unexpected, with its nature, severity or frequency absent from the protocol, consent form, investigator brochure or device labeling. It must be related or possibly related to research participation. It must also suggest a greater risk of harm to participants or others than anyone had known or recognized before.

2. **Tell the sponsor.** The report is due within 24 hours.

3. **Tell the IRB.** The IRB sets its own deadline, which the skill describes as typically 5-10 days.

4. **Leave the FDA decision with the sponsor.** The sponsor determines whether FDA reporting is required.

5. **Build the record.** Documentation has five parts:
   - a description of the unanticipated problem;
   - an analysis of how it meets the criteria for an unanticipated problem;
   - the actions taken to prevent recurrence;
   - the impact on the research and on participants;
   - any protocol amendments or corrective actions implemented.

The analysis in the second part refers back to the three tests in step 1, all of which must be met.